A segmentation fault at the authentication step of a Zoom Meeting SDK for Linux bot has a known cause, according to the `meeting-sdk/linux` skill in the partner-built Zoom plugin: the OpenSSL version is mismatched. The remedy that the skill gives for this crash is a package installation, and the package it names is libssl1.1.